Amazon Bedrock (bedrock-runtime) supports threshold compaction, the automatic summarizing of older context at a token trigger, as a beta listed only for the Messages API. It works there with these models:

- Claude Fable 5.2, 5.1 and 5
- Claude Mythos 5.2 and 5.1
- Claude Opus 5.6, 5.5, 5, 4.8, 4.7 and 4.6
- Claude Sonnet 5.6, 5.5, 5 and 4.6
- Claude Haiku 5.5